Bringing on a new customer takes four ordered steps in one of Anthropic's sample skills: create the account with `create_customer`, set up payment with `setup_payment_method` and wait for the payment method to be verified, create the subscription with `create_subscription`, and send a welcome email with `send_email`. These names are example MCP tools. The third step shows a dependency on the first:

```markdown
### Step 3: Create Subscription
Call MCP tool: `create_subscription`
Parameters: plan_id, customer_id (from Step 1)
```

"The Complete Guide to Building Skills for Claude" gives this onboarding workflow as its example of the sequential workflow orchestration pattern.